A database administrator at a retail chain built a tool that turns buyers' questions into SQL. It began with two tables. Now there are hundreds, and she still pastes every table and column definition into each prompt to Claude, though a typical question touches only a few.

The Claude Cookbook guide "Text to SQL with Claude" (published September 23, 2024) describes this problem: as databases grow larger and more complex, providing the entire schema in each prompt becomes impractical. Its answer is Retrieval Augmented Generation (RAG), which dynamically retrieves the schema information most relevant to the user's query.

In the guide's Python version, each column is described by its table, name and type, and stored as a VoyageAI embedding, a numeric vector representing the text. The user's question is searched against these entries, and only the matching columns fill the prompt's `<schema>` tags.